An agent-tooling engineer, Dong-hyun, is adding a feature to Anthropic's Ruby SDK that reads values which may be hashes or model objects, names tools, parses structured replies and depends on a gem not everyone installs. He is about to write his own utilities for each.

The anthropic-sdk-ruby `CLAUDE.md` says new siblings follow the existing shape, and it names the route for each job:

- Hash-or-model reads go through `Runner#read_field`.
- Tool serialization and API names go through `Helpers::Messages.distill_input_schema_models!` and `tool_api_name`.
- Structured-output parsing goes through the `unwrap` step (`parse_input_schemas!`), which any new response path has to thread through.
- Optional gems follow the lazy `require` in the Vertex client.

Dong-hyun drops his planned utilities, calls these instead, and makes sure his new response path passes through `parse_input_schemas!`.